**I supplied my own CA and key for our Claude Enterprise MCP tunnel. The new CA is added and the proxy restarted. Can I kill the old CA now?**

Not yet. In the procedure for replacing a certificate authority (CA) that you supplied together with its key, revocation waits for a test. Once each install serves the certificate issued from the new CA, test the tunnel with a tool call. When that test passes, ask an Owner (Owner or Primary Owner) to open the tunnel's page from **Organization settings > Tunnels** in claude.ai and revoke the CA under **Certificates**. Give them the old fingerprint that you recorded at the start, so they pick the right entry. Revoking early makes requests fail immediately on any install that still uses the old CA.